**Go wants `PlanInterest`, but my JSON keys are snake_case like `plan_interest`. How should I write the struct I hand to Claude as a schema?**

Keep the Go-style field names and give each field a `json` tag with the snake_case key:

```go
type ContactInfo struct {
	Name          string `json:"name"`
	Email         string `json:"email"`
	PlanInterest  string `json:"plan_interest"`
	DemoRequested bool   `json:"demo_requested"`
}
```

Declare `var contact ContactInfo` and pass its pointer as `anthropic.BetaJSONOutputFormatParam{Schema: &contact}`. The Claude Go SDK generates and transforms the JSON schema for structured outputs from the tagged struct, then unmarshals Claude's response into it.

Using a struct as the schema is a beta feature in Go, so send the request with `client.Beta.Messages.New`. The stable `client.Messages.New` expects a raw JSON schema.